**Two failures after self-hosting Claude Managed Agents: a `404` on Dreams and a `400` on outcomes. Which setting did I miss?**

Neither is a missing setting. Dreams and session outcomes exist on the hosted service and aren't available on a self-hosted server, which puts them in a different category from features such as MCP servers that you can turn on.

Each has its own fix:

- **Dreams:** Requests return `404`. Take those calls out of your client.
- **Session outcomes:** Defining one returns `400`. Describe the task in a `user.message` event and send that to the session.

So the Dreams code is simply deleted, while the content of your outcome definition moves into the message that describes the task.